**Q: I'm finishing off my delegate class for the Zoom Video SDK on Linux. What are the canvas, annotation, alpha channel and file transfer methods I still need to fill in?**

Those four groups hold eight methods of `IZoomVideoSDKDelegate`, the session event interface, according to the Linux API reference in the partner-built Zoom plugin. The canvas pair, `onVideoCanvasSubscribeFail` and `onShareCanvasSubscribeFail`, each pass a `ZoomVideoSDKSubscribeFailReason`, the user and a `void* handle`. Annotations have `onAnnotationHelperCleanUp`, `onAnnotationPrivilegeChange` and `onAnnotationHelperActived`, spelled exactly that way. `onVideoAlphaChannelStatusChanged` takes `bool isAlphaModeOn`. For files, `onSendFileStatus` gets an `IZoomVideoSDKSendFile*` and `onReceiveFileStatus` an `IZoomVideoSDKReceiveFile*`, both with a `const FileTransferStatus&`.

```cpp
virtual void onVideoCanvasSubscribeFail(ZoomVideoSDKSubscribeFailReason fail_reason,
                                       IZoomVideoSDKUser* pUser, void* handle) = 0;
virtual void onShareCanvasSubscribeFail(ZoomVideoSDKSubscribeFailReason fail_reason,
                                       IZoomVideoSDKUser* pUser, void* handle) = 0;
virtual void onAnnotationHelperCleanUp(IZoomVideoSDKAnnotationHelper* helper) = 0;
virtual void onAnnotationPrivilegeChange(IZoomVideoSDKUser* pUser, bool enable) = 0;
virtual void onAnnotationHelperActived(void* handle) = 0;
virtual void onVideoAlphaChannelStatusChanged(bool isAlphaModeOn) = 0;
virtual void onSendFileStatus(IZoomVideoSDKSendFile* file,
                             const FileTransferStatus& status) = 0;
virtual void onReceiveFileStatus(IZoomVideoSDKReceiveFile* file,
                                const FileTransferStatus& status) = 0;
```